Requesting cache diagnostics from a C# program calls for the ordinary non-beta types of the Anthropic C# SDK, because this Claude API feature needs no beta endpoint. The code works with `CacheControlEphemeral` and `ContentBlockParam`, and it adds one assignment written with a target-typed `new()`. That assignment sets `PreviousMessageID` inside `Diagnostics`.

```csharp
using Anthropic.Models.Messages;

// on the request sent through client.Messages.*
Diagnostics = new() { PreviousMessageID = ... }
```